**The `thinking-display-updates-2026-08-18` beta**

`thinking-display-updates-2026-08-18` is the beta sent in the `anthropic-beta` header when a Claude Sonnet 5.5 request using adaptive thinking asks for summaries of the model's progress notes, the user-facing notes it writes between tool calls.

```text
anthropic-beta: thinking-display-updates-2026-08-18
```

The header is paired with `display` set to `"updates"` in the request's `thinking` configuration. That field is named `display_` in the Ruby SDK and `Display` in the C# and Go SDKs. The client then shows each `thinking` block that has text. This setup is for adaptive thinking only: sending `display` with the `between_tools` thinking type returns a 400 error.